`TASK_SPECIFIC_INSTRUCTIONS` is the combined prompt string in Anthropic's Acme Insurance customer support agent, written in Python for the Claude API. It is built with `" ".join(...)` from five separately written constants. Three blocks of static context (company, car insurance and electric car insurance information) come first, followed by the sample interactions and then the guardrails.

```python
TASK_SPECIFIC_INSTRUCTIONS = " ".join(
    [
        STATIC_GREETINGS_AND_GENERAL,
        STATIC_CAR_INSURANCE,
        STATIC_ELECTRIC_CAR_INSURANCE,
        EXAMPLES,
        ADDITIONAL_GUARDRAILS,
    ]
)
```